`Unable to get organization UUID` is an error that Claude Code can show when a session fails to start. It means that Claude Code couldn't read a claude.ai organization from your credentials. The same state can also produce other messages. The organization matters for work with GitHub Enterprise Server, a self-managed GitHub instance, because that support is limited to Team and Enterprise plans.